A length of 800-1200 words with section structure is how TechWolf's Content Studio plugin characterizes blog content, which makes it longer-form than LinkedIn content. Blog work of every listed kind, whether writing, drafting, turning ideas into drafts or editing, is assigned to one skill on the plugin's Claude marketplace page. That skill is `write-blog-post`.